**Troubleshooting: `400` and `404` from the transparency log inclusion endpoint**

The Compliance API endpoint `GET /v1/compliance/transparency_log/inclusion` returns an inclusion proof, the hashes that tie one Access Transparency event to a signed checkpoint of the organization's log. The log is a beta feature. The endpoint takes a mandatory integer `leaf_index` and an optional `organization_id` string.

**You receive `400`.** The request either omitted `leaf_index` or supplied a value that is not a non-negative integer. Zero is valid, and a negative number is not. An activity ID is not accepted either, because the endpoint offers no lookup by that identifier. Send the `transparency_log_leaf_index` value that arrived on the event in the Activity Feed.

**You receive `404`.** The position you asked for lies outside what the latest published checkpoint covers. Two situations share this response:

- The index came from an event the feed served. The condition is transient, since a covering checkpoint is published soon after. Retry following a short delay.
- The index is some other uncovered position, for example one the feed never served. Nothing guarantees that a checkpoint will ever cover it.

The response gives no indication of which situation applies, so the caller has to know where its index came from. Separately, every transparency log endpoint returns `404` until the log exists, which happens when the first Access Transparency event is recorded after enablement.

**You receive a proof.** Verify it with the event bytes you fetched from the feed and the `checkpoint` in the response. If that checkpoint's signature check fails, you have a verification failure, which goes to Anthropic support or your Anthropic account representative.